# Onboarding Note: How Our Research Assistant Trims Its Context

Welcome to the team. Our research assistant calls `claude-opus-5-6` through the Python SDK with web search, and its conversations grow long. We shorten them with context editing, a beta Claude API feature that clears selected content from the history on the server before the prompt reaches Claude. The request looks like this:

```python
response = client.beta.messages.create(
    model="claude-opus-5-6",
    max_tokens=16000,
    messages=messages,
    tools=[{"type": "web_search_20250305", "name": "web_search", "max_uses": 5}],
    betas=["context-management-2025-06-27"],
    context_management={
        "edits": [
            {
                "type": "clear_thinking_20251015",
                "keep": {"type": "thinking_turns", "value": 2},
            },
            {
                "type": "clear_tool_uses_20250919",
                "trigger": {"type": "input_tokens", "value": 50000},
                "keep": {"type": "tool_uses", "value": 5},
            },
        ]
    },
)
```

Two strategies run in this one request. The first clears thinking blocks from older assistant turns and keeps them for 2 turns. The second clears old tool results. Please don't reorder them: when `edits` holds more than one strategy, `clear_thinking_20251015` has to come first.

In the tool strategy, `trigger` says when and `keep` says how much survives. Clearing begins once the prompt passes 50,000 input tokens, and the 5 newest tool use/result pairs remain, because the API removes the oldest interactions first. Both numbers are our choices. Left out, `trigger` would be 100,000 input tokens and `keep` would be 3 tool uses.

To see what happened on a given call, open the `context_management` field of the response. It contains an array named `applied_edits`, with one object for each edit that was applied. Every object names its strategy in `type` and gives statistics on the content and the input tokens that were cleared.